Legacy Zero Data Retention (ZDR) combined with a Business Associate Agreement (BAA) changes where a company sets up Enterprise Frontier Safeguards (EFS). A company on Claude Platform on AWS that has both should use the EFS beta in a new organization. It should not confirm that its current organization is free of protected health information (PHI). That warning covers both channels for confirming: the Verification Portal and the Anthropic account team.